Last week Claude was reading the mobile app's code from the team's Slack channel. Today it tells Anika, the engineering lead, that it can't find the repository, and she doesn't know where to start.

When Claude Tag says in a channel that it has no GitHub access or can't find a repository, there are three possible causes. Anika checks them in this order:

1. **The grant**: whether the repository is granted to this channel.
2. **A fresh thread**: whether the request works in a new thread, since the old thread may be stale.
3. **The installation**: whether the GitHub App installation covers the repository.

The same checks, in the same order, apply whether GitHub never worked in the channel or worked and then stopped, as it did for Anika. For GitHub Enterprise Server repositories, confirm that the GHE host is registered instead of checking the github.com App install.